`tool_choice` has almost no effect on the tool use system prompt size for Claude Sonnet 4, Claude Opus 4 and Claude Opus 4.1. The prompt, added automatically to enable tool use when at least one tool is provided, takes 313 tokens for `auto` or `none` and 315 tokens for `any` or `tool`. All three models are retired, except on Claude Models on Google Cloud (Google managed). Claude Opus 4.1 has a second exception, because it is also still on Bedrock.